The integrator prompt in the Clinical Trial Forecast skill, from Anthropic's anthropics/life-sciences repository, governs how an agent revises the synthesis of a report section. One of its rules reads: "Preserve every established fact and citation from the previous version unless a new source contradicts it (then say so explicitly)." Earlier findings and their references are thus carried into each rewrite, and the one exception, a contradiction from a new source, has to be stated openly.